A front-end designer is drafting messages for a sign-in screen modeled on an example backend. He asks whether he needs one message for an unrecognized address and another for a mistyped password.

He needs only one. The `login` method of the sample `AuthSystem`, shown as Claude Code's response in Anthropic's guide "Scaling agentic coding across your organization", raises the same error in both cases:

```python
user = self.db.get_user_by_email(email)
if not user:
    raise AuthenticationError("Invalid credentials")

# Verify password
if not self._verify_password(password, user.password_hash):
    raise AuthenticationError("Invalid credentials")
```

An unknown email and a wrong password both produce `AuthenticationError("Invalid credentials")`, and the guide's tests check for that text in each case. When the credentials are correct, `login` returns a dictionary with `success` set to `True`, an `access_token`, a `refresh_token`, and a `user` entry holding the user's `id` and `email`.